**Step one is done: the agent that declares my MCP server exists in Claude Managed Agents. What exactly does the next request look like?**

Next comes the session, created with a four-field body:

```bash
curl -X POST https://api.anthropic.com/v1/sessions \
  -H "Content-Type: application/json" \
  -H "x-api-key: $ANTHROPIC_API_KEY" \
  -H "anthropic-version: 2026-10-21" \
  -H "anthropic-beta: managed-agents-2026-04-01" \
  -d '{
    "agent": "agent_abc123",
    "environment_id": "env_abc123",
    "async_tools": { "type": "enabled" },
    "vault_ids": ["vlt_abc123"]
  }'
```

`agent` is the ID of the agent you created, `environment_id` names the environment, and `async_tools` is set to `{ "type": "enabled" }`. `vault_ids` attaches the vault that contains credentials for the MCP server's URL. Neither the server's URL nor its name is repeated in this body, because the agent already declares them in `mcp_servers`.